# Drift audit: five findings on an EFS storage bucket

An infrastructure team compared its hand-built Amazon S3 bucket with the settings that Anthropic's setup file produces for customer-owned storage in Enterprise Frontier Safeguards (EFS, beta). Resources created with your own tooling have to match that file. These were the differences.

| # | Found | Expected |
| --- | --- | --- |
| 1 | KMS key rotation off | Rotation on, for a single-region key in the bucket's own AWS account and region |
| 2 | S3 Bucket Key off | S3 Bucket Key on, with default encryption naming the KMS key by its key ARN |
| 3 | Two S3 Inventory reports | Four: daily reports for `slab/` and `media/` delivered under `inventory/`, plus two for the same prefixes under `safeguards-data/`, delivered under `safeguards-data/inventory/` |
| 4 | No rule for abandoned uploads | Incomplete multipart uploads stopped after 7 days |
| 5 | Inventory reports kept indefinitely | Inventory reports expired after 14 days |

For finding 3, the auditor also confirmed that the bucket policy allows Amazon S3 to deliver the reports into the same bucket. Two neighboring lifecycle rules already matched: old versions under `slab/` and `media/` were deleted after 3 days, and leftover delete markers were being removed.

One item came from the team's roadmap and not from the configuration. They had planned to point Enterprise Frontier Safeguards on Amazon Bedrock at this bucket as well. The auditor struck that plan, because a customer-owned storage bucket shouldn't also serve the Bedrock setup.